**Our Zoom contact center iOS code implements only the older, deprecated error callback. To fix signature drift, I take it we add the new method and have to rip out every compatibility wrapper?**

Adding the new method is right, but removing the wrappers is not required. The Zoom plugin for Claude (partner-built, in anthropics/knowledge-work-plugins) lists this problem as "Error Callback Signature Drift" on the iOS Common Issues page of its contact-center skill. The page says that the drift is caused by implementing only the deprecated callback signature, which matches your situation.

The fix it gives is to implement this callback:

```
onService:error:detail:description:
```

It also says to keep compatibility wrappers as needed, so any wrappers that your app still relies on can stay alongside the new implementation.